`spawnClaudeCodeProcess` is a TypeScript Agent SDK option that accepts a custom function for spawning the Claude Code process. The function's signature is `(options: SpawnOptions) => SpawnedProcess`: it receives the spawn options and returns the spawned process. The option is `undefined` by default. It exists for running Claude Code in virtual machines, containers or remote environments.

```typescript
import { query } from "@anthropic-ai/claude-agent-sdk";

const result = query({
  prompt: "Run the test suite",
  options: {
    // spawnInContainer is your function and returns a SpawnedProcess
    spawnClaudeCodeProcess: (options) => spawnInContainer(options),
  },
});
```